**Q: I've built a few Claude summarizers for short texts and they work well. Now I have very long agreements to handle. Can I reuse the same basic setup?**

Plan for more than the basic setup. The Claude Cookbook guide "Summarization with Claude" (August 2024) recommends implementing effective, advanced strategies when summarizing long documents, and it treats documents beyond typical token limits as a topic of their own. One improvement it suggests is experimenting with different chunking strategies, meaning different ways of splitting a document into parts. Its evaluation included a dedicated prompt, `summarize_long_document`. In the recorded run on notional data, that prompt had the highest mean score of the three prompts tested for both Claude 3.5 Sonnet (about 1.48) and Claude 3 Haiku (about 1.52).